**Design note: tracking Safety Notices and deadlines**

This note covers a review queue for Enterprise Frontier Safeguards (beta) on Claude Platform. Anthropic sends two kinds of items: Safety Cases, each asking the team to investigate a set of messages, and Safety Notices, each a message about one or more cases or about the organization as a whole.

**Where notices come from.** Notice files appear in the Case bucket at the Amazon S3 path `review-notices/<id>.json`. Anthropic never alters one after writing it, so the queue can read each file once. The bucket is incomplete, however, since Anthropic doesn't write every notice as a file. A queue that needs all notices should take them from the Safety Cases API, which lists the full set.

**Which clock applies.** The team has 7 calendar days to respond to a Safety Case, counted from the case's `created_at`. A notice's `respond_by` states when Anthropic asks for an answer and can be `null`. The queue stores the two values separately, because `respond_by` grants no extension to the case's window.

**Routing.** Notices of type `response_requested` go to reviewers, who answer by writing the response file that reports their finding. Notices of type `question` go to whoever contacts the Anthropic account team, which is the channel for answering them.

**Storage changes.** Any plan to change or remove a workspace's Case bucket or safety data bucket is blocked while that workspace has open cases. The team first responds to each one and waits for it to close. Reversing the order risks Anthropic not reading the response file.